**Q: I like knowing what a connector exposes before adding it. Which editing tools does the Tella connector give Claude?**

The Tella connector, which brings a Tella video library into Claude, lists its tools by name in the Claude marketplace. The editing tools include:

- Cutting and removing clips: `cut_clip`, `cut_clip_by_transcript`, `delete_clip`
- Applying edits and cropping: `apply_video_edits`, `auto_crop`
- Zooms and layouts: `add_zoom`, `add_layout`
- Blurs and highlights: `add_blur`, `add_highlight`
- Overlays: `add_overlay`, `add_text_overlay`
- Audio: `add_sound_effect`

Users work with the connector in plain language, for example by asking Claude to trim a clip or to cut a section by quoting the transcript.